Claude Sonnet 5.6 (`claude-sonnet-5-6`), described as the best combination of speed and intelligence, supports ten advisors when it is the executor in the beta advisor tool. The executor does the task; the advisor supplies strategic guidance. The ten are Claude Mythos 5.2, 5.1 and 5, Claude Fable 5.2, 5.1 and 5, Claude Opus 5.6, 5.5 and 5, and Sonnet 5.6 itself. Claude Opus 4.8, Opus 4.7 and Sonnet 5.5 cannot advise it.